# Product values in the Claude Enterprise cost report

The `product` field in rows from `GET /v1/organizations/analytics/cost_report` names the surface that produced the cost. This legacy endpoint is for Claude Enterprise organizations and requires the `read:analytics` scope; `GET /v1/organizations/analytics/cost` is the one to use for new integrations. The field is null unless product is in `group_by[]`, and a grouped row can still be null when its usage can't be attributed to a known surface.

Values include `chat`, `claude_code`, `cowork`, `office_agent`, `claude_in_chrome`, `claude_design`, `claude-tag`, `chat_cowork_unified`, `claude_meetings` and `science`. Several values need explanation.

**`claude-tag`** is Claude Tag, the Claude product in Slack. Its spelling uses a hyphen.

**`chat_cowork_unified`** is Chat and Cowork unified, which places Cowork's features inside claude.ai chat. When a member has it turned on, that member's chat and Cowork usage is reported here and not under `chat` or `cowork`. The value works as a filter only where Chat and Cowork unified is available.

**`claude_meetings`** covers work that Claude Meetings runs for the organization rather than for a user account. Part of that work appears under `claude_code`, including work from before the organization's reports began to show `claude_meetings`. Other Claude Meetings usage, such as Claude using a member's connectors in a meeting, counts as that member's own usage.

**`science`** is Claude Science. Use of the Claude Science plugin in chat and Cowork can instead land under `chat`, `cowork` or `chat_cowork_unified`.

**`cc_security_autopatch`** is work that Claude Security runs for the organization.

**"other"** is how some unattributed usage is reported.